**Mid-conversation system messages become stable history**

A mid-conversation system message is a `role: "system"` entry appended to `messages` in the Claude Messages API. Unless it is turn-scoped (`clear_at: "next_user_message"`, a beta), it joins the stable conversation history once sent and can be cached. On the following turn, move the `cache_control` breakpoint to a block past it, or let automatic caching advance the breakpoint. From then on, the message is read from the prompt cache in the same way as any other turn.